**Script name in one place, full command in another**

To run the form-filling script in an Agent Skill, Claude needs the path and all three arguments, and a detailed step section provides them:

```markdown
**Step 4: Fill the form**

Run: `python scripts/fill_form.py input.pdf fields.json output.pdf`
```

The progress list above these sections is briefer. It identifies each step and the script or file it touches, as in `- [ ] Step 1: Analyze the form (run analyze_form.py)` or `- [ ] Step 2: Create field mapping (edit fields.json)`. This pairing of short checklist lines with complete commands comes from Anthropic's PDF form filling workflow example.